# Resuming saved Claude Code sessions over SSH in Claude Desktop

In a Claude Desktop SSH remote session, the app runs on the user's device and Claude Code runs on a remote host. The `/resume` command in the slash menu lists Claude Code sessions saved on that host so that the user can continue one.

## When the command is offered

Three conditions govern whether `/resume` appears. The device needs the Claude Desktop version that `/resume` requires. It must also send its requests straight to Amazon Bedrock. On versions before 18.19841.0 there is a further condition: the user has to be in a new session in which no message has been sent yet.

A device that reaches Claude some other way than straight to Amazon Bedrock doesn't get the command. Its users still have a route, which is to open a terminal on the host and run:

```bash
claude --resume
```

## What the list covers

The list is tied to a folder. It includes the real path of the folder that the user picked, along with that folder's Claude Code worktrees. A session saved for any other folder falls outside it, and subfolders count as other folders. Someone who picks `~/app` won't find a session that was saved for `~/app/server`. With nothing to show, the list reads `No Claude Code sessions found in this folder on the host.`

Two kinds of session can be absent even when the folder matches. One is a session that Claude Desktop already has for this host, whether it sits in the sidebar or has been archived. The other is a session that a program started, for example through `claude -p`.